Code that parses the result of `GET /v1/organizations/workspaces/{workspace_id}/members` on the Claude API should expect one array, one boolean and two strings that may be null. The array of WorkspaceMember objects is called `data`. The boolean that reports whether further results exist is `has_more`. The two nullable strings, holding the first and last IDs in the list, are `first_id` and `last_id`. These four fields make up the top level of the List Workspace Members response.